# Admin checklist: approving the Claude for Office Entra application

Before granting Microsoft Graph consent for the Claude Office add-ins, compare the consent prompt, or the enterprise application it creates in your tenant, with the values below. Anthropic publishes one multi-tenant application in Microsoft Entra ID, and both the admin consent link and Nested App Authentication use it.

**Identity**

- [ ] Display name is Claude for Office.
- [ ] Application (client) ID is `c2995f31-11e7-4882-b7a7-ef9def0a0266`.
- [ ] Publisher is Anthropic, PBC, a verified publisher.
- [ ] Supported account types are accounts in any organizational directory.

**Redirect URIs the add-in uses**

| URI | Platform | Role |
| - | - | - |
| `https://pivot.claude.ai/auth/callback` | Web | Confirms admin consent; Google sign-in for Vertex AI reuses it |
| `https://pivot.claude.ai/msal-redirect.html` | Single-page application | MSAL response bridge for Office on the web, whose host can't broker tokens natively |
| `brk-multihub://pivot.claude.ai` | Single-page application | Nested App Authentication broker for Office desktop and Mac |

A Microsoft access token never appears in the URL of any of the three.

**After you approve**

The link uses Microsoft's admin-consent endpoint, so the redirect reports just the outcome: a boolean named `admin_consent` and your `tenant` ID. No access token or authorization code is attached, and the page displays a confirmation message only.

Users get their Graph tokens by another route. With Nested App Authentication, the Office host brokers the token into the add-in on the user's own machine, the add-in talks to `graph.microsoft.com` itself, and neither `pivot.claude.ai` nor any other Anthropic endpoint sees the token. MSAL, the Microsoft Authentication Library, caches it in the browser's local storage. One exception applies: for a member signed in to Claude for Outlook with an organization that manages the add-in from the Enterprise Admin Console, new copies stay in memory only.